`workspace_role`, as assigned to a service account in a Claude Platform workspace, governs two things. It determines what the service account can do in that workspace, and it determines which workspace-scoped permissions the account can be granted when it authenticates through federation. The role is supplied in the body of the Claude API request `POST /v1/organizations/workspaces/{workspace_id}/service_accounts`, which adds the service account to the workspace.